**Finding a model with `xhigh` or `max` effort in Claude Code**

To run Claude Code at `xhigh` reasoning effort, you need a Fable model, Opus 4.7 or later, Sonnet 5 or later, or Haiku 5.5. Those models also accept `low`, `medium`, `high` and `max`. If `max` is enough and `xhigh` isn't needed, two older models qualify as well: Sonnet 4.6 and Opus 4.6 take `max` along with `low`, `medium` and `high`, and `xhigh` is the one level they lack. All remaining models have no effort level support.